A second setup token install is a pitfall on a Claude Enterprise MCP tunnel that runs on several clusters. The first install of the tunnel stack with a setup token adds one certificate authority (CA), and the second adds another. Both of the tunnel's two CA places are then taken, so a CA replacement has no room. The way around this is for the clusters to share your own CA.